To put a specific person into a Claude Console organization, an Admin doesn't have to rely on that person finding the organization during sign-up through organization discovery, the feature that matches business email addresses to discoverable organizations. The Admin can add the person directly. This is known as an Admin invitation, and it is done from the Members page, located at platform.claude.com/settings/members.